**Does `end_turn` guarantee that every tool has finished?**

*I treat any non-`tool_use` stop as "done" in my Claude agent. We're adding async tools next sprint. Does that assumption survive?*

It doesn't. The basic manual loop on the Claude Messages API exits like this (Python):

```python
if response.stop_reason == "tool_use":
    ...  # run tools, append messages, continue
else:
    return response
```

The first response whose `stop_reason` isn't `tool_use` is taken as final. With async tools, a tool call can still be running at that moment, even on `end_turn`, and you are expected to send that call's result when it's ready. A loop that has already returned cannot do so.

The SDK tool runner, which automates tool execution, lacks async support too. Plan for a purpose-built async tool loop.